**Can Claude narrate its own tool loop?**

*Quick one. Research agent, many tool calls, users see nothing in between. Does the Claude API offer model-written updates?*

Yes, on some models. The `display` field on the thinking configuration decides what streams while the model thinks, and one of its options streams the short progress notes written between tool calls. That option is the one suited to an agent UI. The condition matters: only some Claude models write these notes, so confirm that yours does before designing the interface around them. If it doesn't, your application can fill the same gap with a status line naming the current tool. Judge the change by the time until users first see anything, with time to first text and time to finish tracked alongside, and run your eval.